One tool call, guaranteed, is what a workflow step needs when a plain text answer is useless to it and two calls would be too many. The Claude API provides this through the `tool_choice` object: choose `any` or `tool` as its type and set `disable_parallel_tool_use` to `true` next to the type. Check the model before sending the request, because a model that lacks forced tool use answers either type with a 400 error.